**Chaining rule files for Code Review**

If `review-api.md` contains the line `@review-security.md`, the security rules won't arrive through it, even when the root `REVIEW.md` includes `review-api.md` correctly. Claude Code's Code Review leaves that inner line as plain text, as it does for an `@` line in a subdirectory's `REVIEW.md` (skill files are treated differently). Linking to the file with Markdown syntax doesn't pull it in. The one-level rule is met by naming both files in the root file:

```markdown
@review-security.md
@review-api.md
```